Retrying refused batch requests is a Claude pattern in which requests from a Message Batch that end with the stop reason `refusal` are collected and sent to another model. Its supported models are `claude-fable-5-2`, `claude-mythos-5-2`, `claude-fable-5-1`, `claude-mythos-5-1`, `claude-fable-5`, `claude-mythos-5`, `claude-opus-5-6`, `claude-opus-5-5`, `claude-opus-5`, `claude-sonnet-5-6`, `claude-sonnet-5-5` and `claude-haiku-5-5`.